"What do I actually need to dig up before I start?" asks a paralegal who has been told to get Claude reviewing contracts by the firm's rules. She has a folder of hundreds of files and one free afternoon.

For Claude to build a contract review standards guide, the reference document that a Claude Project consults during reviews, three kinds of material are the minimum. She needs the review playbook or guidelines, a standard template that shows the firm's preferred language, and any lists of prohibited or flagged terms.

Those three are a floor rather than a target. The more complete the reference materials she gives Claude, the more accurately it captures the firm's standards and approach, so a full playbook is worth uploading in place of a partial excerpt.